For questions about a website's traffic and standing, a Claude user can look to tools named for each topic. Traffic and engagement matches get-websites-traffic-and-engagement, traffic sources matches get-websites-traffic-sources, and referrals matches get-websites-referrals-agg. Rank, similar sites and top sites by category correspond to get-websites-website-rank, get-websites-similar-sites-agg and get-websites-top-sites-by-category-agg. These six belong to the Similarweb plugin in the Claude marketplace.